A Kubernetes operator at a media company is ready to install the chart linking Claude to private MCP (Model Context Protocol) servers. Her draft pastes the token into `values.yaml` and installs next to unrelated workloads.

For MCP Tunnels (private beta), the Tunnels API token goes into an environment variable first, and a dedicated namespace is recommended for isolation:

```shell
read -rs API_TOKEN && export API_TOKEN

helm install mcp-tunnel \
oci://us-docker.pkg.dev/anthropic-public-registry/charts/mcp-tunnel \
--version 0.1.0 \
--namespace mcp-tunnel --create-namespace \
-f values.yaml \
--set api.token="$API_TOKEN"
```

Passing the token with `--set` keeps it out of the values file, but Helm still records it in release history Secrets, which Kubernetes does not encrypt at rest by default. She must revoke the token once the install completes, because it stays recoverable from the cluster until then.